Datadog API timestamps use different units depending on the endpoint. The v1 endpoints generally want Unix seconds. Filter objects in v2 accept `now` or `now-1h`, ISO-8601, or Unix milliseconds. The body of `/api/v2/query/timeseries` wants milliseconds. The reference in the `datadog-api` skill of Anthropic's claude-tag-plugins repository warns that mixing these up is "the most common silent-wrong-result bug."

```
POST /api/v2/query/timeseries
{"data":{"type":"timeseries_request","attributes":{"from":<ms>,"to":<ms>,"queries":[{"data_source":"metrics","name":"a","query":"avg:..."}],"formulas":[{"formula":"a"}]}}}
```